**Auto mode and artifact publishing in Claude Code cloud scheduled tasks**

Auto mode is the permission mode in which a classifier model allows or blocks actions that would otherwise wait for your approval. When a Claude Code cloud scheduled task (formerly a routine, in research preview) runs in auto mode, Claude publishes an artifact without asking once the classifier allows the publish. Some publishes still prompt you first, such as one that matches an ask rule. A new artifact starts private, and you have to share it before others can open it. The separate artifact rules for Accept edits mode don't apply in auto mode.